**Q: Which endpoints go with Zoom's AIC archive and Auto Dialer scopes?**

None are listed. The partner-built Zoom plugin for Claude in anthropics/knowledge-work-plugins includes a reference of Zoom's classic OAuth scopes, taken from Zoom's developer docs, where a scope typically has a short description followed by its associated APIs. These three scopes have the description alone:

- `aic_archive:read:admin`, under Zoom AIC, views all users' AIC archive files.
- `dialer:read:admin`, under Zoom Auto Dialer, is described as "View Dialer".
- `dialer:write:admin`, also under Zoom Auto Dialer, is described as "Manage Dialer".

The reference therefore tells you what each of these permissions is for, but it does not name any API calls that they unlock.